**Q: So I was updating a credential through the Claude API beta, didn't bother to include the secret again, and got a 400 with `credential_auth_required`. What sets that off?**

That error appears when an update leaves the secret out and also does one of two things:

- It lets the credential match a request that it did not match before.
- It changes a setting in `auth`.

Either kind of change, combined with the missing secret, is what `credential_auth_required` describes in the Claude API's Beta reference. The HTTP status is 400. The `details` object is `BetaCredentialAuthRequiredErrorDetails`, and its `error_code` field is `"credential_auth_required"`. Check whether your update widened what the credential matches or touched `auth`.